**We have a shared library that assembles streamed text from the Messages API. Plan is to point it at Managed Agents as is. Any objection?**

Yes: it needs adapting first, because Claude Managed Agents live previews use a different wire format. The Messages API name `content_block_delta` doesn't appear. Preview text arrives in events of type `event_delta`, and the nested `delta.type` is `content_delta`.

A check on the parsed JSON looks like this:

```python
if event["type"] == "event_delta" and event["delta"]["type"] == "content_delta":
    key = (event["event_id"], event["delta"]["index"])
    text = event["delta"]["content"]["text"]
```

The library must also treat the result as temporary and replace it once the buffered `agent.message` with the matching `id` arrives. The Python, TypeScript and Go SDKs already ship an accumulator helper for this format.